**Q: I have Compose directories for both the old and new release of self-hosted Claude Managed Agents. Which one do I use to get only Postgres running for a restore?**

Shut down from wherever the stack was most recently started, and start the database from the old directory.

First run `unset CMA_SANDBOX_WORKSPACE_KEEP`, since a leftover value can re-enable idle cleanup. Then, in the Compose directory where you last started the stack, run:

```bash
docker compose down
```

If a redeploy failed, that directory is the old one. Now change to the old Compose directory, which is where you remain until the restore is finished, and bring up the database alone:

```bash
docker compose up -d --wait postgres
```